**Q: I'm on GNOME, and tapping Alt used to open the application menu in Claude Desktop. After an update it does nothing. Did something break?**

Nothing broke; the shortcut was removed on purpose. Claude Desktop v4.4212.0 (2026-10-29) removed opening the application menu by pressing Alt on its own on GNOME. The reason was keyboard layout switching: people who switch layouts with Alt+Shift had the menu open as a side effect, and since that release Alt+Shift no longer opens it. To reach the application menu from the keyboard, press F10, which still opens it.